Two columns, Contract Name and Counterparty, are enough to load an acquired company's contracts by hand into a post-closing tracker. Adding Contract Type, Annual Value or Assignment Clause text is optional, though a row lacking clause text is marked "not_reviewed" in the `assignment_mechanism` field and flagged for follow-up. The file may be a hand-prepared list, a CSV or Excel export from a contract management system, or the purchase agreement's Material Contracts disclosure schedule. These rules govern the manual upload path in the `--contracts` mode of the integration-management skill, part of the corporate-legal plugin in Anthropic's claude-for-legal.